**The `oversized_image` option and image resizing**

`oversized_image`, given the value `"error"`, tells the Claude API to reject an image that is too large instead of resizing it. It is set through the image block's `transformations` field:

```json
"oversized_image": "error"
```

Without it, Claude models such as Claude Opus 5.6 may downscale the image, and text can become less legible. The option is important for coordinate workflows. Developers should also consider pre-resizing images, cropping them, or both. Oversized `tool_result` screenshots and zoom images returned to the computer use and browser use toolsets are already rejected with a validation error.